For an import of `@canopy/shared` to resolve from both the frontend and the backend of the Canopy project management app, the monorepo needs its workspaces declared at the root. Each of those two packages depends on the shared one through this entry:

```json
"@canopy/shared": "workspace:*"
```

The root file names the project `canopy`, marks it private and lists the five workspaces:

```json
{"name": "canopy", "private": true, "workspaces": ["shared", "backend", "frontend", "infrastructure", "e2e"]}
```

That root `package.json` is a requirement of the Canopy build plan (`prompts/canopy/BUILD_PLAN.md`) in Anthropic's archived riv2025-long-horizon-coding-agent-demo repository.